A podcast production tool had a home-made reviewer agent in its list of helper agents, and the developer had named it `anthropic.advisor`. She then turned on the platform's own mid-turn guidance for the coordinator and left her reviewer in the list. The request came back with a 400.

The cause is a name collision in Claude Managed Agents (beta). The built-in advisor is a model that the primary thread consults mid-turn, enabled with `"advisor": {"type": "enabled", "model": "claude-opus-5-6"}` in the `multiagent` block. Once an advisor is enabled, it reserves the name `anthropic.advisor`, which the platform gives to each consultation thread. Listing an agent with that literal name is then rejected with a 400.

She has two ways out. If the built-in advisor replaces her reviewer, she removes the reviewer from the roster. If she still wants it, she gives it a different name, such as `episode-reviewer`.